**Tampering with locally stored Claude Code policy**

First-launch behavior is what a user gets after removing the local copy of the organization's server-delivered Claude Code policy. Modifying that copy has a different effect: the altered contents can take hold when Claude Code starts, with one exception, namely the values held back until the server has confirmed the payload. Both outcomes concern the cached file for server-managed settings, a feature of Claude for Teams and Claude for Enterprise.